A museum educator writes handouts for school visits and does much of her thinking in conversation with Claude. She is tired of leaving the chat to open a document somewhere else, then coming back to continue.

The Claude marketplace has a listing that addresses this: Zoom Canvas, found at claude.com/marketplace/plugins/zoom-canvas. Its tagline is "Create, organize, and share files effortlessly." According to the listing, connecting Zoom Canvas to Claude lets users create, find, edit and share documents without leaving the conversation. For the educator, those four actions cover starting a new handout, locating last term's version, changing it and passing it to a colleague. The listing page has an "Add to Claude" link, which opens in a new tab.